A freight tracking service written in Java pulls in several Claude SDK artifacts, and its build produces a report of dependency licenses that a developer keeps current. Ahead of the move to Claude API version `2026-10-21`, he starts checking the artifacts one by one to learn which stay MIT and which do not.

One rule settles all of them. In the Claude Java SDK, the switch from the MIT License to the Apache License, Version 2.0, applies to every `com.anthropic` artifact. It begins with the first SDK version that uses `2026-10-21`, and earlier versions keep the MIT License.

After upgrading, he can mark each `com.anthropic` entry in the report as Apache 2.0 with no exceptions. The service's Java code needs no edits on account of the license.